`artifactsDesignSystemsEnabled` ("Allow design systems") is a boolean managed-configuration key in Claude Desktop on 3P (third-party mode), available since version 19.9903.0. It lets users capture colors, fonts, and components once so that Claude applies them to new decks and designs. The key has no effect until Artifacts (`artifactsEnabled`) is on and Design (`artifactsDesignEnabled`), Slides (`artifactsSlidesEnabled`), or both are on as well.